**Activity types for project tag changes**

`claude_project_tag_key_values_updated` and `claude_project_tags_updated` are `type` values in an organization's Compliance API Activity Feed. The first is recorded when a value is added to a tag key. The second is recorded when tags are set on a project or removed from it. In the Claude Admin API's project tags beta, each request that changes something adds one activity. A request that made its change but returned a `503` error might have no activity in the feed.